**When Claude Desktop SSH sessions started showing the real connection error**

An endless "Reconnecting…" or a generic message gave way, on 2026-08-27, to the specific connection error and a Try again button in Code sessions over SSH. Alongside that, background re-dialing of unreachable hosts every few seconds ended, mid-stream network changes were detected within seconds, and links with high latency stopped dropping their own connection. These fixes made up the SSH reconnect improvements in Claude Desktop v1.40609.0.